**I've got the list of tools. What message do I send to actually run one over MCP?**

Use the `tools/call` method. In the Model Context Protocol (MCP) it is a standard JSON-RPC 2.0 request, and its unique `id` is what correlates the request with the response. The `params` object holds three things: `name` (the tool to run), `arguments` (its inputs) and `_meta` (the standard per-request fields). This request runs a weather tool for San Francisco:

```json
{
  "jsonrpc": "2.0",
  "id": 3,
  "method": "tools/call",
  "params": {
    "name": "weather_current",
    "arguments": {
      "location": "San Francisco",
      "units": "imperial"
    },
    "_meta": {
      "io.modelcontextprotocol/protocolVersion": "2026-07-28",
      "io.modelcontextprotocol/clientInfo": {
        "name": "example-client",
        "version": "1.0.0"
      },
      "io.modelcontextprotocol/clientCapabilities": {
        "elicitation": {}
      }
    }
  }
}
```

The server's response carries the same `"id": 3`.